An integration engineer at an engineering conglomerate loops over the group's subsidiaries to collect Claude plugin release histories. Most calls succeed, but one row of her input fails with a 400 and another with a 404.

Her script calls List Plugin Versions in the Claude Plugins API (`GET /v1/organizations/plugins/{plugin_id}/versions`) with a `read:org_audit` key created for all of the parent's linked organizations, choosing each child organization through `organization_id`. The two codes point to different causes. A 400 is returned when the `organization_id` value is neither a UUID nor an `org_`-prefixed ID, for instance a subsidiary's name typed in its place. A 404 is returned when the organization is not a child of the key's parent, or when the Plugins API is not available there.

Availability is limited to Claude Enterprise organizations. Claude Platform (Claude Console) organizations and organizations with HIPAA readiness enabled do not have the Plugins API.